**Which Activity Feed entry follows each Claude Tag credential edit?**

Renaming a Bundle credential shows up as `display_name`, and changing its authentication shows up as `auth`. Editing `allowed_hosts` is the one case with a different label, `host_constraint`. These values appear in `updated_fields` of `ccr_agent_proxy_credential_updated`, unless a customer-managed encryption key (in use, or not checkable) leaves that field empty. A monitor that watches only that event misses an edit made to `path_prefixes` alone, which is recorded solely as `ccr_agent_proxy_rule_updated`. The Compliance API has to be on for recording, and the beta Claude Tag API serves Claude Enterprise organizations only.